**Q: Setting up a Windows machine for Claude Managed Agents. How do I get the `ant` CLI, and are there any traps?**

You can install Anthropic's `ant` CLI inside Windows Subsystem for Linux (WSL), using the same curl command that works on macOS and Linux:

```bash
curl -fsSL https://platform.claude.com/install/ant.sh | sh
```

The trap concerns where your code runs. If you sign in inside WSL with `ant auth login`, run your code inside WSL as well, so that it finds your sign-in. For example, a Python script that uses the Claude SDK to create an agent in the Claude Managed Agents beta should be launched from the WSL shell where you signed in, not from the Windows side.